Before recommending a documentation helper to the members of her coding meetup, Lena wants to know whether other people actually use it or whether she would be pointing them at something obscure.

The Context7 plugin's listing in the Claude marketplace showed 417,801 installs. That number is the count displayed on the listing at the time it was viewed. The plugin provides Upstash's Context7 MCP server, which pulls version-specific documentation and code examples directly from source repositories into an LLM's context. It connects to a hosted remote server at https://mcp.context7.com/mcp, so meetup members would not need local Node.js or npx; they authenticate with Context7 when prompted. The same listing offers an option to install the plugin and a link to view the plugin's source.